To look up details about a file that the assistant produced through tool use, without retrieving the file itself, the Claude Compliance API offers a metadata-only request. The caller places the generated file's ID in the path and receives descriptive fields, while the bytes stay behind a separate `/content` download. This operation is named "Get Claude-generated file metadata", and its method and path are:

```
GET /v1/compliance/apps/chats/generated-files/{claude_gen_file_id}
```